# Questions from a WSL developer about in-app AWS sign-in

*For people who run Code sessions in Windows Subsystem for Linux (WSL) with Claude Desktop on 3P, where the organization reaches Amazon Bedrock through in-app AWS sign-in to IAM Identity Center.*

**Does in-app AWS sign-in work for Code sessions in WSL?**
Yes, in Claude Desktop 20.10192.0 or later. An earlier version can refuse to start these sessions.

**Where does my session get its AWS credentials?**
Claude Desktop obtains them when a task or Code session starts. It exchanges the IAM Identity Center token that it stored at sign-in for short-lived AWS credentials, limited to the configured account and permission set, and saves them in the session's AWS credentials files.

**Will the secret values be in my environment variables?**
No. The session reads the credentials through `AWS_SHARED_CREDENTIALS_FILE` and `AWS_PROFILE`, and the secrets are never handed over as environment variables.

**Does my distribution need any particular setup?**
It has to mount the Windows drive. Claude Code inside the WSL distribution reads the credentials file from that drive. Distributions mount it by default, so this matters mainly if that default was changed.

**What happens when the short-lived credentials run low during a long session?**
The app looks at their expiry ahead of every turn. When expiry is near, it silently uses the stored IAM Identity Center token to get a new set of AWS credentials.